Roughly 30 seconds of an approver's attention is the estimated price of escalating a contract term that didn't need it, and the exchange leaves a record that the approver saw the term. Failing to escalate can end in signing an unapproved term, described as "a one-way door." Because those costs are not symmetric, Anthropic's escalation-flagger skill, in the commercial-legal plugin of the claude-for-legal repository, sets its default as "When in doubt, escalate."